**I tried to remove a teammate from a workspace and got a 403 back. I'm writing error handling now, so is there a specific code I should look for, and where would I find it?**

Look at `error.details.error_code` in the response body. The Claude API's Delete Workspace Member endpoint, called with `DELETE /v1/organizations/workspaces/{workspace_id}/members/{user_id}`, has one error code listed specifically for it: `sandbox_egress_restricted`, which comes with HTTP status 403. Reading that field tells you whether your 403 carried this code.

Your handler should also cover other failures. Like every method in the Claude API, Delete Workspace Member can return the general HTTP errors as well, so `sandbox_egress_restricted` is not the only way the request can fail.